When deleting an organization webhook endpoint through the Claude API, one header can be skipped and another cannot. The value `webhooks-2026-10-07` has to be present on every request, and it goes in `anthropic-beta`, a header typed as an array of AnthropicBeta values. The header that may be omitted is `anthropic-version`, an optional string. These rules belong to the beta method Delete Organization Webhook Endpoint, `DELETE /v1/organizations/webhooks/{webhook_endpoint_id}`, which responds with `404` if the beta value is missing.